**Q: The `/usage` screen in Claude Code shows me warnings. Is there a quick way to act on them, or do I have to hunt down each cause myself?**

There's a shortcut. Claude Code 2.1.305 improved the `/usage` command so that each warning is a one-line fix that names its source, which tells you where the warning comes from. Pressing `f` applies the fixes.

You'll see the same fixes outside `/usage` as well. The Claude Code changelog for 2.1.305 says that they also appear in VS Code and in the `/doctor` command. In `/usage` itself, the routine is to read each one-line fix, check the source that it names, and press `f` to apply them.